On a device with its own Claude Code managed settings, an administrator may want Claude Desktop to prompt before a specific use of a tool, for example `Read(~/.ssh/**)` or, in Code, `Bash(curl *)`. Since v5.11492.0 (2026-11-12), `ask` rules with arguments like these have produced the approval prompt on such devices, unless `allowManagedPermissionRulesOnly` is set in the device's managed settings. The rules belong in the `builtinToolPolicy` setting.